Seeing a GEO study run by run, or seeing only the runs of one data type, is possible while reviewing samples ahead of a download. For example, this command shows just the "RNA-Seq:PAIRED" runs of GSE110004:

```bash
python scripts/sra_geo_fetch.py list GSE110004 --filter "RNA-Seq:PAIRED"
```

The restriction by data type is done by `--filter`, and the runs are enumerated by the `list` subcommand of `sra_geo_fetch.py`, which Anthropic's bio-research plugin includes in its nextflow-development skill.